An analyst lets Claude run a long coding job with few interruptions. Later he sees that a CSV from his project folder was attached to a web form without any prompt. He asks whether something broke.

Nothing broke. In Claude Desktop on third-party (3P), version 19.39161.0 or later, Claude can upload files from a local Code session to pages in the built-in browser, and two permission modes relax the approval step. In Auto mode and in bypass permissions mode, most uploads from the session's folders go ahead without the user's approval. Files kept elsewhere are treated differently in those two modes: an upload from outside the session's folders waits for the user's approval, unless the safety classifier reviewed the upload and allowed it. His CSV sat inside the session's folders, which explains the missing prompt. Organizations using the Enterprise Admin Console might not have uploads available.